# Procurement questionnaire: adopting Claude through a Google Cloud project

An engineering lead completed these answers in late October 2026 for a company with services in several languages.

**Which offering is requested?**
Claude Models on Google Cloud (Anthropic managed), launched on October 22, 2026. It is distinct from the Google managed offering with a similar name.

**Who operates the service?**
Anthropic operates the Claude API. We reach it through our Google Cloud project.

**How are access and billing handled?**
Google Cloud IAM controls access, and Google Cloud Marketplace handles billing.

**Is a faster-output option available?**
Yes for the model we want. Fast mode for Claude Opus 5.5 was announced for this offering on October 22.

**Which Anthropic client libraries are current?**
The following versions were released on October 21, 2026, together with API version `2026-10-21`, and each sends that version by default.

| Package | Version |
|---|---|
| C# SDK | 13.0.0 |
| Java SDK | 3.0.0 |
| Python SDK | 2.0.0 |
| Go SDK | 2.0.0 |
| Ruby SDK | 2.0.0 |
| `ant` CLI | 2.0.0 |
| TypeScript SDK | 1.0.0 |
| PHP SDK | 1.0.0 |

**Under what license are they distributed?**
Apache 2.0. The earlier versions used the MIT License, so our existing records need an update for each upgraded package.

**What engineering work does upgrading a library involve?**
There are two separate pieces. One is the move to API version `2026-10-21`, for which Anthropic published a migration guide. The other is a set of breaking changes in the SDKs and the CLI that apply regardless of the API version.